A graduate researcher named Lena deleted her Claude API key yesterday after accidentally pasting it into a public forum post while asking for help. Her script for summarizing interview transcripts now needs a fresh credential before it can run again, and she wonders where to get one.

She can generate it herself in the Claude Console, on the same page where she removed the old key. After logging into her account, she opens the API keys page at platform.claude.com/settings/keys and clicks the "Create key" button. That produces a new API key for her script. Anthropic advises saving the new key somewhere secure, for example in a secrets management system, and keeping it out of version control. Should she still see suspicious API activity afterward, the next step is to contact Anthropic's Support team.